**Why a key that reads chats may be unable to delete them**

Read access and delete access are granted separately in the Claude Enterprise Compliance API. A Compliance Access Key holding only `read:compliance_user_data` can retrieve chats, files, and projects, but that scope is not enough for the four endpoints that delete chats, files, project documents, and projects. Those endpoints all require a second scope, granted at key creation, named `delete:compliance_user_data`.